**What sorts of conflicts between an AI use case and company policy does the aia-generation skill expect to find?**

The aia-generation skill, part of the ai-governance-legal plugin in Anthropic's claude-for-legal repository, names four common kinds of drift between a use case and the company's AI policy:

- The policy prohibits AI use in a category, and the use case falls in that category. The instruction is to stop.
- The policy requires human review, but the deployment has no human step. The design needs to change.
- The policy requires disclosure to affected parties, and the disclosure mechanism hasn't been built.
- An approved vendor list exists and this vendor isn't on it. A procurement step is required.

Claude flags each mismatch in the AI impact assessment.